**Status saves, but a note usually cannot**

A developer working on a staff shift-scheduling tool belongs to an organization on a HIPAA-ready Enterprise plan. She marks a security control as Completed in claude.ai and finds that she cannot attach an explanation. She suspects that nothing was stored at all.

Her sign-off is an attestation on the Security posture page in claude.ai. It has fields, which include the control, the value, the dates, and her account. It can also have a comment, the written answer saved with it.

On a HIPAA-ready Enterprise plan, Anthropic stores the fields, so her saved Completed value is kept. Comments usually cannot be saved on this plan, which explains what she saw. Any comment that is saved is stored, and the plan does not shorten how long Anthropic stores the fields or a saved comment.